The organization-level setting on a Claude Enterprise plan is a toggle that an Owner or Primary Owner uses to turn a feature on or off for the entire organization. It works as the main switch, with custom roles serving as per-member switches underneath it. When a feature is disabled here, no custom role can grant access to it. Features that Anthropic has forced on or off by contract can't be changed this way.